**Q: I want to write project and company files by hand for the memory-management skill in Anthropic's productivity plugin. What structure do its templates use?**

A project file lives at `memory/projects/{name}.md`. It starts with the codename, other names and status, followed by the sections What It Is, Key People and Context. The made-up sample opens with:

```markdown
# Project Phoenix

**Codename:** Phoenix
**Also called:** "the migration"
**Status:** Active, launching Q2
```

Company information goes in `memory/context/company.md`, which has three tables: Tools & Systems, Teams and Processes. The Tools & Systems table includes a column for internal names; its sample row for Salesforce lists "SF" or "the CRM". Both templates are in the anthropics/knowledge-work-plugins repository.